An internal gateway at a museum's audio-guide company has several middleware layers, and each layer adds its own `anthropic-beta` header line when it needs a Claude beta. After traffic moved to Claude on Google Cloud, only one of the betas took effect.

Google Cloud reads a single `anthropic-beta` header and ignores any others in the request. The way to send several betas by header is to write all their names into one header, separated by commas:

```
anthropic-beta: thinking-binding-controls-2026-08-01,mid-conversation-tool-changes-2026-07-01
```

The gateway should collect names from its layers and emit the header once. This form applies wherever betas travel by header: the Claude API, Claude Platform on AWS, Microsoft Foundry, Google Cloud and `bedrock-mantle` endpoints. Amazon Bedrock's InvokeModel API uses the body's `anthropic_beta` array instead. Not every platform accepts every beta, so each name still needs checking per platform.